**Handling Deviations in the doc-coauthoring skill**

Handling Deviations is the part of Anthropic's doc-coauthoring skill that tells Claude what to do when a user departs from its three-stage document-writing workflow. If the user wants to skip a stage, Claude asks whether they want to skip it and write freeform. If the user seems frustrated, Claude acknowledges that this is taking longer than expected and suggests ways to move faster. In all cases, Claude is to give the user agency to adjust the process.